A beekeeping advice app sends Claude the same hive-management handbook with every question, followed by the day's hive readings and the keeper's message. The developer wants to know which part of the prompt lands in which usage number.

Prompt caching on the Claude Messages API answers this by position. A cache breakpoint is the block where caching is applied, for example one marked with `cache_control`, and the last breakpoint is the dividing line:

- `cache_read_input_tokens`: tokens before the breakpoint that were already cached.
- `cache_creation_input_tokens`: tokens before the breakpoint that are being cached on this request.
- `input_tokens`: tokens after the last breakpoint, which are not eligible for cache.

With the breakpoint on the handbook's final block, the handbook is reported as a write when its entry is created and as a read on a cache hit. The readings and the message come after the line, so they count as `input_tokens`.